A note left by a former teammate is blank for a backend developer at a dog-walking marketplace, so he figures that removing the security sign-off it belongs to cannot lose anything. What isn't visible, he assumes, isn't there.

That assumption fails on the Security posture page in claude.ai. The sign-off is an attestation, a value that a member saves on a control, and the note is its comment. Choosing **Clear attestation** destroys the comment along with it, whether or not the person clearing can read that comment. There is no undo for the deletion.

If the page says that it no longer shows the comment for his organization, he should leave the attestation alone and contact the Anthropic account team. If it says that a comment couldn't be loaded, he should reload the page and try again.